**Who does what in a Kubernetes-to-Claude federation**

Workload Identity Federation (WIF) for the Claude API divides work among the token issuer, Kubernetes and the developer.

**The issuer signs tokens.** For self-managed clusters such as kubeadm, k3s, OpenShift and on-premise distributions, the cluster API server is the OIDC issuer. EKS, GKE and AKS have provider-managed issuer URLs. With SPIRE, the SPIRE OIDC Discovery Provider takes the role. For any other distribution or managed provider, register the URL that the cluster reports.

**Kubernetes rotates the pod's token.** Given this source in a `projected` volume, it writes a fresh JWT to the mount path and replaces it before `expirationSeconds` elapses:

```yaml
- serviceAccountToken:
    audience: https://api.anthropic.com
    expirationSeconds: 600
    path: token
```

**The developer chooses values that agree.** The projection needs the audience and lifetime that the federation rule expects. The rule, which maps matching tokens to an Anthropic service account, has a lifetime field of its own, separate from the 600 seconds above. Anthropic's example rule sets these fields:

```json
"workspace_id": "wrkspc_...",
"oauth_scope": "workspace:developer",
"token_lifetime_seconds": 3600
```

**The developer decides how wide the rule is.** A trailing `*` in `subject_prefix` makes a prefix match, so `system:serviceaccount:inference:*` admits every service account in the `inference` namespace. That is appropriate only when all of them should map to a single Anthropic service account.

**The developer maintains inline keys.** When an issuer is registered with `inline` JWKS keys, meaning keys pasted from the cluster, updating them after a signing key rotation falls to the developer. Such rotations are uncommon and typically come with cluster upgrades. After one, token exchanges fail with a signature error until the new JWKS is pushed to the issuer.